**Stopping one screen too early**

A developer at a dental-lab ordering service entered the company's AWS account ID in Anthropic's Verification Portal, waited for the AWS admin to run the setup, and clicked **I've granted access**. He then left for lunch, believing that the account was connected.

The link isn't finished at that point. The portal has saved the attempt, but only in that browser, so he should return to the same one. If the portal asks what the account is used for, he answers **Internal use** or **Customer use**. The final step runs in this order:

1. Click **Verify**.
2. Wait until the portal says that the account is linked.
3. Follow any further prompts.
4. Click **Done**.

**Done** opens the account's page, where the status should read **Linked**.